**Q: I expected our AWS bill to itemize Claude usage, but Claude Platform on AWS shows up as one row. Did we misconfigure something?**

Nothing is wrong. Claude Platform on AWS appears on the AWS bill as a single line item measured in Claude Consumption Units (CCUs), the unit used for marketplace invoicing. AWS Cost Explorer gives a similar view, showing aggregated CCUs.

The detail you're after is in the Claude Console, which offers a real-time cost breakdown. For Claude Platform on AWS, you get to the Claude Console through the AWS Console. Use the bill and Cost Explorer for the CCU total, and the Claude Console to see how the spend breaks down.